**My worry with multi-agent setups is that one bad exception kills everything. What happens in the Cookbook's latency team if a helper blows up?**

The team keeps going. In the Claude Cookbook's Python notebook "Multi-agent teams under latency pressure and budgets", `run_agent` catches the exception and marks the agent "crashed":

```python
except Exception as e:
    hub.status[name] = "crashed"
    final = f"[{name} crashed: {e!r}]"
    log(hub, clock, name, final)
    if report_to is None:
        raise
```

A helper has `report_to="lead"`, so the crash message is delivered to the lead as its final report. The lead has no `report_to`, so its exception is re-raised to your code.

Endless loops are bounded separately. `run_agent` defaults to `max_turns=40`, helpers are started with 15, and an agent that reaches its limit returns a message like `[lead stopped after max_turns=40]`.